**Delegating whole tasks to Claude Tag**

Claude Tag, addressed as `@Claude` in a workspace channel, can take on more than single questions. It can reply on its own, run work on a schedule and keep going while the requester is away, so a person can hand it a whole task or an ongoing responsibility. Such a handoff has four steps: pick the work, write the request, let Claude work, and review the result. The test for the request is whether Claude understands the job well enough to know when to step in, when the work is done, and how to decide something while the requester is not around.

Picking the work starts with a shift from step-by-step thinking to outcome thinking. The requester imagines delegating to someone who understands the workspace completely and asks what that person should pull together or figure out. Two checks follow. One concerns access: Claude needs to reach the tools, files and threads that the task depends on, and the question `@Claude what can you access from this channel?` settles any doubt. When something is missing, the task moves to a channel that has it, or an admin connects the tool. The other check concerns visibility. The chosen channel must suit the work, and sensitive work belongs in a private channel.

Outcome thinking carries into the wording of the request. It opens with the goal and the reason behind it, describes a good result, and says where that result will go. Steps and constraints are added where the requester cares about them. The remaining details can stay unwritten, because knowing the intent lets Claude make good calls on points that were not spelled out.